**Two earnings figures for one year**

A junior associate at a lending firm is checking a spreadsheet and finds two different EBITDA numbers for the same company and fiscal year. He assumes one is a typo.

Both can be correct, a point made by the synthetic analyst note in the knowledge wiki example data of Anthropic's claude-quickstarts repository (a demo document, not real research). EBITDA can be defined more than one way. A credit agreement's Consolidated EBITDA definition can permit addbacks beyond the company's own non-GAAP adjusted EBITDA: transaction costs, changes in deferred revenue, and other items management treats as non-recurring. In the note, the fictional Example Capital Research estimates Squarespace's FY2023 Consolidated EBITDA at approximately $252M on the Credit Agreement definition, against a reported adjusted EBITDA of $235.4M. The associate's fix is to label each figure with its definition instead of deleting one.